# Review: a team's onboarding note for Claude Code on mobile

A developer drafted this note for teammates who want to continue Claude Code work from the Claude app for iOS or Android.

```text
1. Run /ios if you have an iPhone or /android if you have an Android phone.
2. Quit your current session and run: claude remote-control
3. Shut down the computer and continue from the app.
4. If the app says "Not available in this app", reinstall it.
```

**Line 1.** The commands are valid, but the distinction is unnecessary. `/mobile`, `/ios` and `/android` all do the same thing in a Claude Code session: they show a QR code for claude.ai/mobile, which opens the right app store for the phone.

**Line 2.** `claude remote-control` starts a session with Remote Control, the feature that lets the app drive a session on your computer. Nobody has to quit first, because `/remote-control` works inside an open session. Add the connection step as well: scan the QR code that the terminal can display, or tap **Code** in the app and pick the session from the list.

**Line 3.** This breaks the setup. Remote Control needs the machine on, with Claude Code or the Desktop app running. Teammates whose computers will be off should use a cloud session or a project.

**Line 4.** Replace this advice. For **Not available in this app** or **Not available in a mobile browser**, ask an Owner whether the organization restricts access to the Claude mobile apps. Mention too that a missing Code tab may mean the plan or organization does not include these features.